The use-case index of `zoom-general`, a reference skill in the partner-built Zoom plugin of anthropics/knowledge-work-plugins, lists three guides on OAuth patterns. "Backend Automation (S2S OAuth)", where S2S means server-to-server, runs server-side jobs with account-level OAuth credentials. "Server-to-Server OAuth with Webhooks" combines account OAuth with event-driven backend processing. "SaaS App OAuth Integration" implements user-level OAuth in multi-tenant SaaS apps. A fourth, separate guide, "Token and Scope Troubleshooting", is for debugging OAuth scope and token mismatch issues.